**Q: Where on disk does the corporate-legal plugin keep the files for each matter, and what's in them?**

The `matter-workspace` skill in Anthropic's claude-for-legal repository stores all matter data under `~/.claude/plugins/config/claude-for-legal/corporate-legal/matters/`. Each matter gets a folder named after its slug, the matter's short name:

```
matters/<slug>/matter.md
matters/<slug>/history.md
matters/<slug>/notes.md
matters/<slug>/outputs/
```

In `matter.md` you will find the client, counterparty, matter type, key facts and overrides. The `history.md` file is a dated log of events, decisions, drafts and reviews, while `notes.md` holds free-form working notes. The `outputs/` subfolder is optional and collects skill outputs for that matter.